`quickdesign image generate` with `--model nano-banana-2` performs an image edit in the QuickDesign CLI. It accepts one or more `--reference-image` flags, and the `-p` prompt points to those images by the labels `@Image1` and `@Image2`. Options such as `--aspect-ratio 9:16` and `--resolution 2K` set the shape and size, while `-o <file> --wait` names the output file.

```bash
quickdesign image generate \
  --model nano-banana-2 \
  --reference-image ~/path/to/avatar.jpg \
  --reference-image ~/path/to/product.jpg \
  --aspect-ratio 9:16 --resolution 2K \
  -p "@Image1 holds a product matching @Image2 exactly. ..." \
  -o ~/output.png --wait
```